**Tool output gets its own `tool` role in the history, right?** *That's how I planned to store it for Claude's async tools.*

No. The Python program in Anthropic's async tool loop tutorial for the Claude Messages API uses only `user` and `assistant` messages. The `messages` list begins with a single `user` message that holds the request. Each stored reply from Claude is appended as `{"role": "assistant", "content": content}`. Tool results travel in `user` messages whose content is a list of `tool_result` blocks, each tied to its call by `tool_use_id`.

```python
messages: list[MessageParam] = [
    {
        "role": "user",
        "content": "Run the tests of the api package and tell me what failed.",
    }
]

# A results message has this shape (call is a tool_use block):
{"role": "user", "content": [
    {"type": "tool_result", "tool_use_id": call.id, "content": "api, web"}
]}
```